Diego's launch scripts pass model IDs ending in `[1m]` to Claude Code. After updating, he notices that some model names appear without that ending or its label, and he worries that he must edit every script before they fail.

The scripts can stay as they are. Claude Code 2.1.311 (October 26, 2026) changed model names and IDs to drop the `[1m]` suffix and its label on models where the suffix has no effect. The release kept accepting the suffix, so an ID written with `[1m]` still works as input. The change was limited to models on which the suffix does nothing, which is why only some names look different. If one of his scripts reads a model name back from Claude Code and matches on `[1m]`, that match is the part to revisit.